**I've used a few travel tools already. What does the Tripadvisor plugin for Claude say its main job is?**

Its listing in the Claude marketplace puts it in one sentence: "This tool's primary function is to ground accommodation planning in factual, real-time data along with opinions from other travelers." Two kinds of input are named there. One is factual, real-time data, and the other is what fellow travelers think. The plugin's functions retrieve hotel details, availability, pricing, photos, and nearby points of interest, as well as Tripadvisor reviews and review ratings. By the listing's account, planning where to stay is meant to rest on both the data and the opinions.